**The `frameReceived` signal in the Zoom Qt renderer example**

`frameReceived(QImage)` is the Qt signal that carries each converted video frame to the widget in `QtVideoWidget`, the Qt example in the Zoom plugin's Video SDK Linux guide. The frame callback emits it with `img.copy()`, a step the guide comments as thread-safe. The signal is connected to the `updateFrame` slot, which turns the image into a pixmap and calls `update()` to trigger a repaint. `paintEvent` then draws that pixmap with `QPainter::drawPixmap(rect(), pixmap_)`.

```cpp
// Emit signal (thread-safe)
emit frameReceived(img.copy());
```

```cpp
void updateFrame(QImage img) {
    pixmap_ = QPixmap::fromImage(img);
    update();  // Trigger repaint
}
```